A URL or a snippet of code is something you may need to type exactly, even in the middle of a spoken exchange with Claude. You can type it into the same conversation and then go back to talking, and Claude keeps everything said before. The reverse works too: a chat that started as typed text can carry on aloud once your hands are busy. Switching between text and voice mode in the Claude apps preserves the previous context in both directions.